**Q: Running a workshop where attendees bring their own AWS accounts. Which Claude models are safe picks if I want everyone eligible?**

Choose from the six models marked Open on Amazon Bedrock's `bedrock-mantle` endpoint, meaning they're open to all Amazon Bedrock customers:

- Claude Fable 5.1: `anthropic.claude-fable-5-1`
- Claude Fable 5: `anthropic.claude-fable-5`
- Claude Opus 4.8: `anthropic.claude-opus-4-8`
- Claude Opus 4.7: `anthropic.claude-opus-4-7`
- Claude Sonnet 5: `anthropic.claude-sonnet-5`
- Claude Haiku 4.5: `anthropic.claude-haiku-4-5`

Each attendee still needs Amazon Bedrock model access enabled in their account for the model you pick. Bedrock sets criteria per model, so anything outside these six requires a look at the model access page in the AWS console.